Two engineers on a market-research product disagree in a planning meeting. One says "threads" will shrink their growing requests. The other says that threads belong to Claude Managed Agents, which their product doesn't use. Their agent is a hand-written loop that calls the Messages API directly.

They are describing two different features with similar names. Session threads are part of Claude Managed Agents. Message threads are part of the Messages API: the server keeps a conversation for a short time, and each later request sends only the new messages plus the previous response's `id`.

For a loop built on Messages requests, message threads are the one that applies. The feature is in beta, and the team turns it on by sending the `message-threads-2026-08-12` header and a `thread` field, with `{"type": "create"}` on the first request and a `continue` value afterward.